Claude Models on Google Cloud (Google managed) is a platform where Google Cloud sets the prices for Claude fast mode. Fast mode, which provides up to 2.5x higher output tokens per second, is available there through the Messages API for Claude Fable 5.2, Claude Mythos 5.2 and Claude Opus 5.6. The prices for this platform are found under Cloud platform pricing.